When the currency lookup in Lena's bookkeeping assistant times out, her code sends back the words "request timed out" as though they were a normal answer. Nothing in the message marks the call as failed.

Model Context Protocol (MCP) sampling has a flag for this. `ToolResultContent`, the block that reports a tool's outcome to the assistant, includes an optional boolean `isError` stating whether the tool use resulted in an error. Its default is false, so Lena's unmarked result counts as not an error. With `isError` set to true, `content` typically describes what went wrong:

```json
{
  "type": "tool_result",
  "toolUseId": "call_123",
  "content": [{ "type": "text", "text": "Currency lookup timed out" }],
  "isError": true
}
```

Successful results can simply omit the field. `ToolResultContent` is deprecated as of protocol version 2026-07-28 (SEP-2577), remaining in the specification for at least twelve months.